All tools enabled is the result of saying nothing about tools, in both the old and the current format of Claude's beta MCP connector for the Messages API. Under the deprecated `mcp-client-2025-04-04` header, a Model Context Protocol (MCP) server definition simply had no `tool_configuration`. The current equivalent is an entry in `tools` with just a type and a server name:

```json
{
  "type": "mcp_toolset",
  "mcp_server_name": "example-mcp"
}
```

This is an MCPToolset that leaves out both `default_config` and `configs`.